**Q: In the Claude Cookbook memory notebook, I never see code that actually runs the file operations Claude asks for. What keeps the conversation going and carries those out?**

A: A Python helper called `run_conversation_loop()`, defined in `demo_helpers.py`, handles that work. The memory tool (`memory_20250818`) lets Claude keep files under a `/memories` directory, and it is implemented client-side, so your code has to execute the operations. The helper does four things:

1. It calls Claude's API with the memory tool enabled.
2. It executes the tool uses, which here are memory operations.
3. It continues until Claude stops using tools.
4. It returns the final response.

The notebook imports it like this:

```python
from memory_demo.demo_helpers import run_conversation_loop
```